A Claude Code managed settings file, which can carry the `availableModels` model allowlist, applies to a Cowork session when the file is present where that session runs. Cowork is the agentic-work tab in the Claude Desktop app, and its sessions run on Claude Code. Remote Cowork sessions are hosted on Anthropic-managed VMs. A file that was deployed to the user's device isn't present on those VMs, so it doesn't apply to remote sessions.